The `-r` / `--raw-output` flag of the Anthropic CLI (`ant`) prints string results without quotes, in the manner of jq. Starting with `ant` 2.7.0, it covers error output as well: when `--transform-error` applies a GJSON path to an error response and selects a string, `-r` removes the surrounding quotes from that string too.

```sh
ant beta:agents retrieve --agent-id agent_01... \
  --transform id --transform-error '<GJSON path>' -r
```